# Troubleshooting: a Claude Code command is missing or says "not available"

**Symptom.** You type a slash command or pass a CLI flag in Claude Code, and it returns "not available" or does not appear to exist.

**See what your session offers.** Run `/help`. It shows what is actually available in the current session, which makes it the check to use whenever you doubt that a command exists for you.

**Cause 1: the capability is switched off.** Four capabilities are off by default: sandboxing, remote control, scheduled cloud jobs and voice. Your organization's policy may also disable them. When a command or flag responds with "not available," the likely explanation is that your admin has not enabled it for your workspace, so the admin is the person to ask.

**Cause 2: you assumed it needed installing.** Several commands that look like add-ons arrive with Claude Code itself:

| Command | Kind |
| --- | --- |
| `/color` | Built-in command |
| `/btw` | Built-in command |
| `/simplify` | Bundled skill that ships with the CLI |
| `/loop` | Bundled skill that ships with the CLI |

There is no plugin to hunt down for any of these four.

**Cause 3: it was somebody's custom skill.** A colleague may have shown you a skill that they wrote themselves. Anyone can build one by adding a `SKILL.md` file under `.claude/skills/<name>/`, where `<name>` is the skill's folder:

```
.claude/skills/<name>/SKILL.md
```

If your setup has no such folder for that skill, ask the colleague for the file or write your own.